**Do task budgets and on-demand compaction work together at all?**

They do, apart from one field. `output_config.task_budget.remaining`, the `remaining` value of a task budget, produces a 400 error in two places on the Claude Messages API: on the request that sets `compaction`, and on any later request whose `messages` carry the returned `compaction` block. Because the block stays in your history, leave `remaining` out from the compaction request onward.

If you compact through the SDK tool runner, it passes the task budget along unchanged, so `remaining` must be unset there too or the compaction request fails with a 400. On-demand compaction is in beta and needs the `compact-2026-09-04` header.